An orchestra's librarian asks her parts-management assistant to page through a long changelog and then open a PDF score in a viewer window. The first step hangs, and the second shows nothing.

The assistant relies on Claude's bash tool (`bash_20250124`), in which Claude requests shell commands and the application runs them in its own session. That session is command-line only, which rules out GUI applications such as a PDF viewer. It is also non-interactive: `less`, `vim`, password prompts and any other command that waits for input on stdin cannot run.

The developer steers the assistant toward commands that print their output and exit, such as `cat` in place of a pager. Every command also gets a deadline. When it passes, the application stops the shell and everything the command started, restarts the session, and returns a `tool_result` with `is_error` set to `true`.